The lifecycle pattern for Zoom Rivet in the Zoom plugin's `rivet-sdk` skill ends with two steps that follow starting the receivers. Step six is to persist tokens and state for OAuth workloads and to enforce signature verification. Step seven is to monitor module-specific failures and to rotate secrets and version with the changelog cadence. Rivet is a Node.js server framework, and the plugin is a partner-built Claude plugin in anthropics/knowledge-work-plugins.